Checking hybrid retrieval at several cutoffs takes one Python call in the Claude Cookbook's September 13, 2024 contextual retrieval guide. The metric, Pass@k, tests whether a query's golden (correct) chunk is among the first k results, and k defaults to 5, 10 and 20. Setup reads the JSONL queries and creates the Elasticsearch keyword index from the `ContextualVectorDB`:

```python
original_data = load_jsonl(original_jsonl_path)
es_bm25 = create_elasticsearch_bm25_index(db)
```

The output is a dict keyed by k, holding results and the semantic versus BM25 breakdown. The function is `evaluate_db_advanced`, whose display label `db_name` defaults to `"Hybrid Search"`.